The shutoff sequence for dynamic workflows (beta) on a self-hosted Claude Managed Agents server puts the server setting after the agent changes. First, list your agents, and have the owners of those with type `multiagent_20261001` turn workflows off in the agent's workflow settings. Next, ask the creators of scheduled deployments and clients that use an earlier version of those agents to switch to the new version. Then change the server setting. While the feature is off, an agent that still has workflows can't be used to start a session.